# Exercise with solution: policies for a supplier-invoice agent

**Problem.** An agent on Claude Managed Agents (beta) reads supplier invoices in its sandbox, drafts a summary, checks published price lists on the web and settles invoices through `send_transfer`, a custom tool that your application runs. Supplier emails are relayed into the session as user messages. Assign each tool a permission policy: `always_allow` (the server allows the call), `always_ask` (it holds the call for approval) or `auto` (it evaluates the call).

**Method.** Begin with `auto`, the recommendation for most tools. Switch to `always_ask` where changes outside the sandbox cannot be undone, or where relayed text or text in a tool result should not be enough to trigger the tool.

**Solution.**

| Tool | Policy | Reason |
| --- | --- | --- |
| `read`, `glob`, `grep` | `always_allow` | They read sandbox files and change nothing |
| `write`, `edit` | `auto` | Here they only change drafts in the sandbox |
| `bash` | `always_ask` | The application relays end-user text |
| `web_fetch` | `auto` | A fetched URL can carry data to the site it points to |
| `web_search` | Depends | See below |
| `send_transfer` | `always_ask` | It moves money |

For `web_search`, `allowed_domains` controls which sites supply results and leaves the content of the query untouched. Choose `always_ask` if the agent handles data you would not want sent in a query, and `always_allow` otherwise.

For `send_transfer`, neither `auto` nor `always_allow` is acceptable. Any tool for payments, withdrawals, transfers or payouts needs a person's approval on each call. Since this one is a custom tool, your application must not run a call until a person has approved it.